**If I publish my plugin to Anthropic's directory, can Free users get it, or only subscribers?**

Free users can get it on claude.ai. After you submit the plugin from the developer portal at https://claude.ai/directory/manage and it's published, people on Free, Pro, Max, Ultra, Team, and Enterprise plans can find it and add it on claude.ai.

The other surfaces are narrower: adding the plugin in Cowork and using it in Claude Code are for people on paid plans. Keep that in mind when you design. A component that chat ignores, such as a local MCP server that the app starts as a command, won't run for someone using the plugin in a claude.ai chat.